Transcript export is a step in removing a Slack channel from Claude Tag with Anthropic's Terraform provider. It comes after checking the channel in claude.ai and before deleting the `anthropic_beta_claude_tag_slack_channel` resource block for the second `terraform apply`. Export whichever transcripts you must keep; in them, the channel is named by its agent ID. The order matters because the removal deletes the channel's sessions, memory, settings and other Claude Tag data with no way to undo it. The Claude Tag API is in beta for Claude Enterprise organizations only.